Pricing for Claude Opus 5.6 (`claude-opus-5-6`) is quoted per million tokens (MTok):

| Item | Price per MTok |
| :---- | :---- |
| Input | $4 |
| Output | $20 |
| 5-minute cache write | $5 |
| 1-hour cache write | $8 |
| Cache read | $0.20 |

The three cache rates apply to prompt caching. Requests sent through the Batch API get a 50% discount on input and output, which brings those two prices to $2 and $10 per MTok.